**What a server's tool is called inside Claude Code**

Noor, a mobile developer, wants to pre-approve her dice tool on the command line. In her server code the tool is just `roll_dice`, and she isn't sure what name Claude Code expects.

Her tool comes from an MCP server, a program that gives Claude tools it can call. Claude Code names MCP tools in the pattern `mcp__<server>__<tool>`, with double underscores between the parts. Noor registered her server as `quickstart`:

```bash
claude mcp add --transport http quickstart http://localhost:3000/mcp
```

Her `roll_dice` tool is therefore `mcp__quickstart__roll_dice`. That full name is the value she passes to `--allowedTools`, the flag that lets Claude call a tool without asking first. It is also the `name` to look for in the `tool_use` block when she runs `claude -p` with `--output-format stream-json --verbose` to inspect the call.